`GetMeetingVideoController()`, called on `IMeetingService`, is the gateway to camera and gallery helpers in the Zoom Windows Meeting SDK. The Zoom plugin's navigation guide in Anthropic's knowledge-work-plugins repository lists three getters on the video controller that it returns. `GetMeetingCameraHelper()` covers the remote camera, `GetSetVideoOrderHelper()` covers the order of videos in the gallery, and `GetMyCameraController()` covers the local camera device.